**Q: Don't want my claude.ai skills in Claude Code. How do I turn that off?**

Set `syncClaudeAiSkills` to `false` in your Claude Code settings. That stops skills from your Claude account from syncing into Claude Code.

The setting controls a feature of Claude Code v2.1.273 or later: when you sign in with the same Claude account, the skills enabled in your Claude settings load in the terminal, and `/skills` lists them under "claude.ai sync." If Claude Code is signed in with an API key or runs on a cloud provider such as Amazon Bedrock, skills don't sync in the first place.